An electrician receives a drafted quote and has no idea where the total came from. Unless he can trace it, he will open his old invoices and work the price out again himself.

The proposal-builder skill in Anthropic's Small Business plugin is written to avoid that. Its output template tells Claude to "always show the comparables," meaning the past jobs behind the price. The reason given is that comparables are the difference between a price the owner can approve in ten seconds and one the owner rebuilds from scratch.

They appear on a "Based on" line with dates and amounts. The template's made-up example prices five rooftop units at USD 18,650 and cites two jobs: Fairmount Commercial, March 2026, 4 units, USD 14,200, and Corwin & Bay, November 2025, 6 units, USD 21,300. Both work out to USD 3,550 per unit.